`debug: true` enables debug logging in the Zoom Meeting SDK Web. In Client View it is passed to `ZoomMtg.init()`, where it logs to the console; in Component View it is passed to `client.init()`. For mobile devices, the troubleshooting guide in the partner-built Zoom plugin (anthropics/knowledge-work-plugins) recommends vConsole, created with `new VConsole()` when the user agent indicates a mobile device.

```javascript
// Client View
ZoomMtg.init({
  debug: true,  // Logs to console
});

// Component View
client.init({
  debug: true,
});
```